**Q: Comment threads nest forever. How do I describe them without a cycle?**

So my `replies` property points back at the comment schema, but I really want Claude looping over this tool in code. How should I rewrite it?

**A:** Programmatic tool calling on the Claude API (Claude calling tools from the code execution container, `code_execution_20260120` or later) rejects a recursive `$ref` with `Circular $ref detected`. Removing the cycle from `input_schema` makes the tool eligible, and there are two ways to do it.

You can unroll the recursion to a fixed depth, then explain any deeper nesting in the innermost level's `description`. Alternatively, swap the recursive property for a plain object and describe its shape in words:

```json
"replies": {
  "type": "object",
  "description": "Maps reply IDs to comments, each with text and its own replies object."
}
```